A team on Google Cloud that wants to work from the command line needs to know which `ant` release first covered its platform. The answer is 1.39.0 of the Anthropic CLI, published on 2026-10-07, which introduced support for Claude Platform on Google Cloud. Microsoft Foundry support came separately, in version 2.6.0 on 2026-11-04.